**Q: With the Python Agent SDK, `tool_use_result["resourceLinks"]` sometimes throws a KeyError, and on big results the list looks cut short. Bug?**

Both behaviors are by design. `resourceLinks` is the key on `UserMessage.tool_use_result` that lists the `resource_link` blocks from an external MCP server's tool. The Claude Code CLI leaves the key out when a result has no links, and also on results from subagents, so use `.get("resourceLinks", [])`.

The shortening comes from two caps. The CLI keeps no more than 50 links per result, and it stops adding links once the list reaches 64 KiB of serialized JSON. The size cap means a list can be cut off below 50 entries. Check your versions too: the key requires Python Agent SDK 0.2.150 or later and Claude Code v2.1.257 or later.